**Starting a Claude Code session on a GitHub Enterprise Server repo gives me `Unable to get organization UUID`. Does that mean it can't find our GitHub organization?**

No, the organization in that error is your claude.ai organization. `Unable to get organization UUID` at session start means that Claude Code couldn't read a claude.ai organization from your credentials. The thing to look at is therefore how you're signed in to Claude Code. Run `/login` and use an account that belongs to your Team or Enterprise organization, because support for GitHub Enterprise Server (GHES) is limited to those two plans. A missing link to your own GitHub Enterprise account can show up differently in a cloud session, as "Authentication failed while accessing the repository".